Owen supervises litigation for a regional utility. His worry is specific: if a database search for an obscure court's procedure turns up almost nothing, he does not want the gap quietly filled with material he never approved.

The subpoena-triage skill in Anthropic's claude-for-legal repository (litigation-legal plugin) addresses this with a rule called "No silent supplement". It applies when a query to the configured legal research tool (Westlaw, CourtListener, Trellis, Descrybe or a firm platform) returns few or no results for the forum's rule, variant or pinpoint. In that case the skill tells Claude to report what was found and stop. Claude is not to fill the gap from web search or model knowledge without asking.

The skill's stated reason is that a lawyer decides whether to accept lower-confidence sources, and the skill does not decide for them. The choice of how to continue goes to Owen.